**Code review: a shrinking `remaining` value in a Claude agent loop (Python)**

The change under review builds `output_config` for each request of an agentic loop on Claude Opus 5.6, using task budgets (beta), the advisory token allowance for a whole loop. The loop resends its full, uncompacted history each time and relies on prompt caching, which reuses previously processed prompt prefixes.

```python
# Rebuilt before every follow-up request
output_config = {
    "effort": "xhigh",
    "task_budget": {
        "type": "tokens",
        "total": 128000,
        "remaining": 128000 - tokens_spent_so_far,
    },
}
max_tokens = 4096
```

**Comment 1: stop decrementing `remaining`.** The server injects its own countdown marker on each request, and that marker does not match across requests. Lowering `task_budget.remaining` from the client adds a changing value that invalidates any cache prefix containing it. Choose the budget once, on the initial request, and let the model regulate itself against the server-side countdown. For this full-history loop, omit `remaining`:

```python
output_config = {
    "effort": "xhigh",
    "task_budget": {"type": "tokens", "total": 128000},
}
max_tokens = 128000
```

**Comment 2: deliberate changes are allowed, at a cache cost.** If the user asks for extra work, send a new `task_budget` in the top-level `output_config` on the next request. The budget belongs to the rendered prompt, so cache entries made under the earlier value won't match.

**Comment 3: `max_tokens` is too low.** At `xhigh` effort, as at `max`, it should be at least 64k to leave space for thinking and acting in each request. It need not sit below or above `total`, since it limits one request while the budget spans the loop.